**Q: Someone may have had access to the host running our Claude Code self-hosted Agent Proxy, so possibly more than the key got out. Is revoking and replacing the key enough?**

No. The leaked-key response covers a leak of the Agent Proxy key alone. If the proxy's other files, its Kubernetes Secrets, or its cloud identity may be exposed, follow the response for an exposed Agent Proxy machine instead, and treat everything the proxy had or saw as exposed.

That response replaces the proxy. You cut off the old one, rotate the credentials it could read, and set up a new proxy on a new VM or pod with a new key, new certificate authorities, and a new cloud identity if it needs one. Don't reuse the old proxy's files or backups.